The CloudBees Unify MCP Server is the Claude marketplace connector that gives AI agents direct access to CloudBees Unify, a DevSecOps platform. For authentication, it relies on a sign-in that the platform already has. Its listing states that agents authenticate with the same sign-in used for the CloudBees Unify web interface.